**Q: I remember `/autocompact` in Claude Code being one global number for all models. Now I switched models and my value didn't carry over. Bug?**

It's a change in behavior, and your memory is correct for older releases. Before Claude Code v2.1.288, `/autocompact` saved a single window for every model, stored as the top-level `autoCompactWindow` setting. From v2.1.288 on, the command saves the window per model, under the current model in `modelSettings` in your user settings.

To get one compaction threshold across all models again, set the key yourself in a settings file such as `~/.claude/settings.json`:

```json
{
  "autoCompactWindow": 200000
}
```

A size saved for a model with `/autocompact` still beats this key in the same file for that model.